Claude Code inherits the user's complete environment, but it needs guidance on which custom tools and scripts to use, according to Anthropic's November 2025 guide. The guide recommends documenting them in CLAUDE.md, the project context file, with tool names, basic usage patterns and when to invoke them. If a tool offers help through a `--help` flag, the file should mention it so Claude knows to check. Complex tools should come with examples of common invocations the team uses regularly.